Next week Amara, a documentary producer, will have lunch with a composer a colleague recommended. She wants more than a name: what this person does, and whether there is common ground or a mutual acquaintance to open with.

Bondery, a personal relationship manager available as a plugin for Claude, has a skill for this called get-to-know. The marketplace listing describes it as deep research on one person before you meet them, "using what Bondery holds." That condition matters, because the research draws on the information stored in Bondery. It covers three things: what the person does, what the user has in common with them, and who they both know. These are the three things Amara wanted for her lunch. The get-to-know skill is read only.